An identity engineer tells Sofia that their provider wants each login request to state which service the access token is meant for. Sofia administers Claude Code for a research group and needs to name the group's LLM gateway in that request.

Claude Code's `inferenceIdpOidc` setting, which lets developers sign in to an LLM gateway with company accounts, has a `resource` field for this. It is a string naming the gateway that the access token is for, and Claude Code sends it as an RFC 8707 resource indicator:

```json
{
  "inferenceIdpOidc": {
    "clientId": "YOUR_CLIENT_ID",
    "issuer": "https://login.microsoftonline.com/YOUR_TENANT_ID/v2.0",
    "bearerTokenType": "access_token",
    "scopes": "openid profile email",
    "resource": "https://llm-gateway.example.com"
  }
}
```

Setting `bearerTokenType` to `"access_token"` makes Claude Code send the access token to the gateway, and it requires `scopes`. The key has Managed scope and needs Claude Code v2.1.347 or later.